**Why a copied cURL command still targets the hosted address**

Two snippets copied from Anthropic's hosted Managed Agents guides can behave differently in a terminal prepared for a self-hosted Claude Managed Agents server. An SDK or CLI snippet goes to your server, because the SDK and the `ant` CLI read the address from `ANTHROPIC_BASE_URL` and the key from `ANTHROPIC_API_KEY`. A cURL snippet has `https://api.anthropic.com` written into its URL, so setting variables doesn't redirect it. Swap that address for `$ANTHROPIC_BASE_URL` first. Claude Code and `docker compose` read the same variables, so don't run them in that terminal.